The decision about what to do with a fraud referral packet belongs to the payer's special investigations unit (SIU) workflow, not to the model that prepared it. Packets are therefore only written to disk for review, under `$CLAUDE_HEALTHCARE_DATA/fraud-detection/out/`, and Claude is instructed not to send or publish anything itself. This instruction comes from Anthropic's `fraud-detection` skill for Medicare and Medicaid claims, published in the GitHub repository anthropics/healthcare.